**Claude Managed Agents on Amazon Bedrock in the TypeScript SDK**

Claude Managed Agents on Amazon Bedrock gained support in the Anthropic TypeScript SDK with version 1.16.0, which was released on 2026-12-01. The release's other API change was a new error code, `storage_not_ready`. A TypeScript project that targets Managed Agents on Bedrock therefore needs 1.16.0 or a later version of the SDK.